An application team asks Kwame what shape his forecast tool's results have. He has been keeping a handwritten JSON description of the output next to his Rust code and updating it whenever a field changes.

His server uses `rmcp`, the Rust SDK for the Model Context Protocol (MCP), and it has a builder for this. `schema_for_output`, from `rmcp::handler::server::tool`, builds the JSON Schema that a tool advertises for its results. The types describing those results derive `JsonSchema`, and their doc comments become property descriptions in the schema:

```rust
use rmcp::handler::server::tool::schema_for_output;
use rmcp::schemars::{self, JsonSchema};
use serde::Serialize;

#[derive(Debug, Serialize, JsonSchema)]
pub struct Forecast {
    /// Latitude the forecast is for.
    latitude: f32,
    /// Longitude the forecast is for.
    longitude: f32,
}
```

These paths match `rmcp` 3.4 as used in the MCP weather tutorial. `schema_for_output` concerns results only; incoming arguments are unwrapped by `Parameters`.